**Controlling which domains a shared Claude Code environment reaches**

With the unified HIPAA configuration applied, a domain allowed under **Allow network egress** doesn't carry over to an organization's shared Claude Code cloud environments, so it has to be allowed for the shared environment by its own procedure. Without that configuration, restricting domains is done in the environment's network settings. A Team or Enterprise Owner edits the shared environment at **Organization settings > Cloud environments**, enters the permitted domains, and sets network access to **Limited**.